**`files.download` versus `files.retrieveMetadata` (Anthropic TypeScript SDK)**

`client.files.download` and `client.files.retrieveMetadata` both take a file ID and a parameters object in the Anthropic TypeScript SDK, and both send GET requests. `download` requests /v1/files/{file_id}/content and returns the file's content as a `Response`. `retrieveMetadata` requests /v1/files/{file_id}, without the `/content` suffix, and returns `FileMetadata`.

```ts
client.files.download(fileID, { ...params })         // -> Response
client.files.retrieveMetadata(fileID, { ...params }) // -> FileMetadata
```